MCP connection retry in Claude Managed Agents (beta) happens on the next transition from `session.status_idle` to `session.status_running`. It applies when a Model Context Protocol (MCP) server is unreachable or rejects the supplied credential. Neither failure stops the session, which starts and can still be interacted with. How to respond in the meantime is the developer's decision: block further interaction, trigger a rotation of the credential, or let the session go on without the tools of the affected server.